Sofia added an Amazon Bedrock upstream with `assume_role` to the Claude apps gateway (Claude Code v2.1.281 or later) for one research team. She later finds that account serving ordinary requests from developers across the company.

Assuming a role doesn't restrict who uses the upstream. Without a `groups` list, every developer the gateway admits can use it. To limit which models a developer can use, she sets `availableModels` in a policy under the `managed` section of `gateway.yaml`.

Order matters too. A request for a built-in model name can still reach this upstream, and the gateway signs it with the same role. Unless the research account should also serve those models, Sofia moves the upstream to the end of the `upstreams` list.